Priya maintains an MCP server for her company's warehouse system. One of her tools is harmless on some calls and risky on others, depending on what it is asked to do, and she wishes its safety label could differ from one call to the next. She wonders whether the Model Context Protocol has settled this.

The MCP Tool Annotations Interest Group treats it as unresolved. Its charter calls such labels runtime annotations, meaning annotations that change between invocations of a tool, and lists among its open questions whether they should be added to the protocol. The existing annotations it evaluates are `readOnlyHint`, `destructiveHint`, `idempotentHint` and `openWorldHint`. Priya's case is the kind of real-world use case the group gathers from server authors, and its Discord channel is #tool-annotations-ig. The group only produces recommendations; specification changes go through the SEP process.